An appliance-repair assistant opens manufacturer manuals online while it works with customers' service records. The developer treats opening a page as harmless reading and has left web access wide open.

Fetching is not purely inbound. On Claude Managed Agents (beta), any URL that the `web_fetch` tool opens can carry data to the site it points to. For that reason `allowed_domains`, the allowlist on each web tool, acts as a security control on `web_fetch`. The developer lists only the manufacturers' sites that the agent needs.

The `web_search` tool gets its own `allowed_domains` list, naming the sites that results should come from. Both lists should be set in every type of environment: `limited`, `unrestricted` or self-hosted. This matters especially for the last two, because neither an `unrestricted` environment nor a self-hosted sandbox limits the web tools.